**Q: Our console connection has a custom Bedrock base URL that I don't want to touch, because Claude Desktop uses it. Can we still run Claude for Excel?**

Yes, with a separate connection. The Claude for Microsoft 365 add-in supports neither a custom Bedrock base URL nor Bedrock Mantle, which leaves an admin two routes in the Enterprise Admin Console. The first is to change the connection on the Connection page, but that also changes it for Claude Desktop. The second suits your case:

1. Turn off "Allow sign-in from the Claude add-in" under Office Agents and select "Save changes".
2. Deploy the add-in with its own connection.
3. Ask members to select "Sign out".